**The firewall allowlist and the Microsoft 365 connector**

The firewall allowlist in the Setup window of Claude Desktop on third-party (3P) has included, since the week of December 7–11, 2026, the hosts from which the Microsoft 365 connector gets file content. Connectors let Claude work in other apps, and 3P is the setup where Claude runs through a provider the organization chooses. Admins export the allowlist again and add the new entries to their firewall or proxy rules.